"Dim the kitchen lights" used to work in a smart home assistant running on Claude Haiku 5.5. Since the developer made it reply with no reasoning first, some commands get a friendly reply while the lights stay on, and others print the function call on screen as ordinary words.

Both symptoms are known costs of turning off thinking, here with `thinking={"type": "disabled"}` on the Messages API. Without thinking, Claude Haiku 5.5 can leave out a tool call that the task requires, or it can write the call as plain text instead of a real tool call.

For speed, lowering effort is the better first step, since Claude can then still think about the occasional hard request. Turning thinking off fits short tasks that were measured as too slow even at `low` effort, and code built and tested without thinking until it can be retested.